The validate request for external keys, the Admin API's term for customer-managed encryption keys, is the follow-up to both `external_key.failed` and `external_key.recovered` in Claude API organization webhooks (beta). Return `2xx` for the event first. Then put the event's `data.id` in place of `{external_key_id}` and authenticate with an Admin API key or an `org:admin` token:

```
POST /v1/organizations/external_keys/{external_key_id}/validate
```